**`pricing.models` is a partial override**

`pricing.models` maps model IDs to prices on a self-hosted Claude Managed Agents server, which uses them to compute session cost for session budgets. An entry has two fields, `input` and `output`, both in US dollars per million tokens and both quoted in the settings file. The map doesn't need to cover every model. A model that is left out keeps its default, which is Anthropic's list price as of the server's release.